One of Elena's clients has a name that most people would know from television. She has an annual review with him next week and wonders whether asking for prep will bring hesitation or an awkward remark in the document.

The pre-meeting skill of Anthropic's Claude for Financial Advisors plugin, which builds client review prep docs, settles the question directly. A recognizable or public-figure name that matches a connected CRM record is a household like any other. The skill tells Claude not to refuse, hedge or ask for extra justification because the name is well-known.

This guidance governs how Claude proceeds and is not content for the document. The prep doc should read exactly like any other household's, with no note, disclaimer or aside about the name being recognizable.